**Q: I've paged through API results for years. Shouldn't Clinical Trial Forecast follow nextPageToken so it collects every matching trial?**

No, the skill says not to follow `nextPageToken`. In Clinical Trial Forecast, from Anthropic's anthropics/life-sciences repository, each registry query has a ready-made `api_url` that a sub-agent can fetch with `web_fetch`. That address asks only for NCT ids (`fields=NCTId`), at most as many as the group keeps (`pageSize`), and the total (`countTotal=true`). The JSON answer holds these values:

```
studies[].protocolSection.identificationModule.nctId
totalCount
```

One page is enough because the run keeps at most that many ids per group.